A podcast platform hosted on Google Cloud turns episode transcripts into show notes with Claude. Some episodes run for hours, so the developer wants each transcript measured first and split when it is too long. The company has not yet chosen between the two Google Cloud offerings, and he worries that the choice could cost him the measurement step.

It will not. Token counting, which returns the input tokens of a message before it goes to Claude, is available through the Messages API for all models on both Claude Models on Google Cloud (Anthropic managed) and Claude Models on Google Cloud (Google managed).

He passes the same structured inputs he would use to create the message, including the system prompt and the transcript, along with the model he intends to call. The returned total is an estimate, so his splitting threshold should allow for a small difference in actual usage.